Matching on a claim that the token does not carry guarantees that an Anthropic federation rule never passes, whatever value you enter. For Azure workloads using Workload Identity Federation to reach the Claude API, this appears as a claim name mismatch on the caller's client ID. If the decoded Microsoft Entra token has `ver` set to `1.0`, it contains no `azp` claim, because `azp` and its v1.0 counterpart never coexist in one token. Match the client ID on `appid`.